**Worked example: following a configuration file over MCP**

A client built on the Model Context Protocol (MCP), version 2026-07-28, wants to hear when `file:///project/config.json` is updated and when the server's tool list changes.

Start with the server's side. In `ServerCapabilities`, the object that describes what a server supports, a `resources` entry appears if there are any resources to read, and `{ "resources": {} }` is the baseline. Two optional booleans refine it. The flag `subscribe` states whether the server supports subscribing to resource updates, and `listChanged` states whether it supports notifications for changes to the resource list. Watching one known file is the case that `subscribe` describes.

Next, the client sends `subscriptions/listen`. This method replaces the HTTP GET endpoint used previously, and it ensures that HTTP and STDIO behave consistently.

```json
{
  "jsonrpc": "2.0",
  "id": "listen-1",
  "method": "subscriptions/listen",
  "params": {
    "_meta": {
      "io.modelcontextprotocol/protocolVersion": "2026-07-28",
      "io.modelcontextprotocol/clientInfo": {
        "name": "ExampleClient",
        "version": "1.0.0"
      },
      "io.modelcontextprotocol/clientCapabilities": {}
    },
    "notifications": {
      "toolsListChanged": true,
      "resourceSubscriptions": ["file:///project/config.json"]
    }
  }
}
```

Both wishes sit inside `notifications`. The array `resourceSubscriptions` holds the address of the configuration file, and `toolsListChanged: true` opts in to tool list changes. In `_meta`, the client identifies itself as `ExampleClient` version `1.0.0`, states protocol version `2026-07-28` and passes an empty capabilities object. Nothing else was requested, and the server MUST NOT send other notification types on this stream.